A voice kiosk in a museum reads aloud the first content block of each response. On certain turns it finds no text there, and those turns are the ones where the exhibit database, an MCP server, was queried for its tools.

The kiosk sends the Claude API beta `mcp-client-2026-09-15` for the MCP connector. Under that beta, a response for which the API fetched a server's tool list starts with one `mcp_tool_listing` block per server fetched. With two servers fetched, two such blocks come first, so jumping to `content[1]` isn't reliable either. Code that reads `content[0]` must skip by block type, as in this Python line over the parsed JSON response:

```python
blocks = [b for b in response["content"] if b["type"] != "mcp_tool_listing"]
```

Use the filtered list only for display. The assistant message goes back into the history as it came, with the listing blocks included.